# Getting an hour-long prompt cache in Claude Code through a gateway

When Claude Code traffic passes through a gateway, obtaining a one-hour cache lifetime involves the gateway itself, and the step depends on which kind you use. On the Claude apps gateway, it is an administrator's job, done through a gateway policy. On an LLM gateway that you set with `ANTHROPIC_BASE_URL`, a piece of the request for the hour travels in a header, which must be forwarded without modification. That header is `anthropic-beta`.